After re-running the summarization tests himself, Priyan finds that the pass-rate analysis no longer picks up any of his results. He is following the Python notebook in the Claude Cookbook guide "Summarization with Claude" (August 7, 2024), which finds result columns by combining a Promptfoo provider label with a prompt name:

```python
models = ["3.5 Sonnet", "3.0 Haiku"]
col = f"[{model}] prompts.py:{prompt}_result"
```

Those two labels belong to the recorded run checked in as `data/results.csv`, which compared the older Claude 3.5 Sonnet and Claude 3 Haiku. The loop only uses a column `if col in df.columns`, so names that don't match are skipped. Anyone who re-runs the Promptfoo eval must change the list to the provider labels in `evaluation/promptfooconfig.yaml`:

```python
models = ["Sonnet", "Haiku"]
```